A reviewer who approves a channel removal from the Terraform code alone can miss some of what gets deleted. Claude Tag holds configuration for a Slack channel that Terraform never displays, and the channel's plugin list is one such item. All of it goes when the channel is removed, with no way back. The check that closes this gap happens in claude.ai, before the channel's `anthropic_beta_claude_tag_slack_channel` resource is destroyed. It applies to Claude Enterprise organizations, the only ones with access to the beta Claude Tag API.